Partway through a lesson, a teacher sometimes has to spot an item in the plan at a glance. To make that possible in a Claude Doc, the item is separated from the surrounding script as a quote block or a one-cell table, and its first line carries the label in bold. The `k12-lesson-plan-creation` skill in the anthropics/k12-teacher-skills repository calls this kind of content a `callout`.